Best practices for Claude Platform workspaces put planning first. An organization decides how its workspaces will be structured before creating any, considering billing, access control and usage tracking needs. Once workspaces exist, it configures spend and rate limits to prevent unexpected costs and ensure fair resource distribution. It also audits access regularly, reviewing workspace membership periodically so that only appropriate users keep access.